**XML-encoded category definitions**

XML encoding is how the Claude Cookbook guide "Classification with Claude" (May 19, 2024) presents its insurance ticket category definitions to Claude in its simple classifier. The guide, whose Python code sets the model to `claude-haiku-5-5`, chooses this format because it makes the information easier for Claude to interpret. Each definition sits in a `<category>` element with a `<label>` and a `<content>` description. Encoding information in XML is a general prompting strategy for Claude.

```xml
<category>
<label>Billing Inquiries</label>
<content> Questions about invoices, charges, fees, and premiums Requests for clarification on billing statements Inquiries about payment methods and due dates
</content>
</category>
```